**Task polling: when to stop and how to resume (MCP Tasks extension)**

Task polling in SEP-2663, the Model Context Protocol (MCP) Tasks Extension proposal created 2026-04-27, means sending `tasks/get` requests to follow a request that a server processes asynchronously. Clients SHOULD continue until the task reaches a terminal status or until they invoke `tasks/cancel`. They SHOULD also persist task IDs to durable storage, which lets polling resume after a crash or restart. Both points are SHOULD-level recommendations. SEP-2663 is Final and serves as a historical record, while the current specification is authoritative.